The `data` array returned by `GET /v1/compliance/apps/sessions/local`, the Claude Compliance API's "List local sessions" endpoint, holds one page of sessions sorted by `created_at` descending. Because `created_at` is the time of a session's first retained inference call, the most recently started sessions come first. When sessions share the same `created_at`, a fixed server-side order breaks the tie. The `updated_at` field, which records the last retained inference call, never takes part in the ordering.